**Briefing: feature coverage of the Zoom Meeting SDK for Windows**

This briefing summarizes what the partner-built Zoom plugin for Claude says, in its Windows Meeting SDK skill, about the features that a C++ application can reach and the examples that demonstrate them.

**Controllers.** A controller is the object through which code uses one meeting feature. The skill puts their number at 35+ and names audio, video, chat, recording, participants, screen sharing, breakout rooms, webinars, Q&A, polling, whiteboard, captions and AI companion, noting that the list continues. Code obtains a controller from the meeting service:

```cpp
IMeetingAudioController* audioCtrl = meetingService->GetMeetingAudioController();
IMeetingChatController* chatCtrl = meetingService->GetMeetingChatController();
```

**Starting point.** Of the ten examples that the skill lists, SkeletonDemo carries the note "start here". It is a minimal example that joins a meeting.

**Raw data examples.** Three of these bring data into the application: GetVideoRawData subscribes to raw video streams, GetAudioRawData subscribes to raw audio streams, and GetShareRawData captures screen share content. Two send data out: SendVideoRawData supplies custom video as a virtual camera, and SendAudioRawData supplies custom audio as a virtual mic.

**Feature examples.** The remaining four each cover one meeting capability. LocalRecording handles local MP4 recording, ChatDemo covers in-meeting chat functionality, CaptionDemo deals with closed caption and live transcription, and BreakoutDemo shows breakout room management. Recording, chat, captions and breakout rooms are all areas that also appear in the controller list.